**Variant B beat my baseline, but the baseline's own reps disagree with each other by a wide margin. Can I call B the winner?**

Not on that evidence. A rep is one repeated run of the eval, and when the baseline's per-rep scores swing widely, an apparent win can't be told apart from ordinary variance. B may simply have landed on a good draw. In a hill-climb on a Claude-powered app, where each round's edit is judged by re-running a fixed eval, you want low run-to-run variance at small rep counts. Two remedies are available: raise the number of reps, or move to a calmer slice of the eval. Either is better than chasing noise with further edits.